Unsure whether your Claude organization can split eligible and ineligible end customers across workspaces? Look at what a new workspace shows on the Data retention page of the Claude Console (platform.claude.com/data-controls/retention). Standard data retention is what workspaces have in an organization that lacks the zero data retention arrangement this split requires, which is called Legacy ZDR.